**Q: If my tool code throws an exception in a Claude Managed Agents session, I just log it and move on. The call gets closed out anyway, right?**

Logging isn't enough. In Claude Managed Agents (beta), a custom tool call stays open until it has a result, and a failure in your code doesn't supply one. Catch the exception, then send a `user.custom_tool_result` with `"is_error": True` and text that says what went wrong. In this Python example, `run_deploy` is your own deployment code and `call_id` is the `id` of the `agent.custom_tool_use` event:

```python
def deploy(call_id: str, tool_input: dict[str, object]) -> None:
    try:
        text, is_error = run_deploy(tool_input), False
    except Exception as error:
        text, is_error = f"Deploy failed: {error}", True
    client.beta.sessions.events.send(
        session_id,
        events=[
            {
                "type": "user.custom_tool_result",
                "custom_tool_use_id": call_id,
                "content": [{"type": "text", "text": text}],
                "is_error": is_error,
            },
        ],
    )
```

Success and failure both reach the same send call.